**Three skill sets for a life sciences AI team**

Translating scientific needs into AI opportunities is work for domain experts from each major function. Tuning performance and spotting emerging capabilities falls to data scientists, while an understanding of integration and data flows comes from technical architects. Anthropic says all three belong in a center of excellence, a specialized team dedicated to sustaining and expanding AI capability, in its Enterprise AI Transformation Guide for Life Sciences.